**Our test rigs have huge high-density monitors. Can I pass the raw captures straight to Claude Opus 4.8 for computer use, or is there a cap?**

There is a cap. Computer use, where Claude works from screenshots that you send it, functions across resolutions on Claude Opus 4.8 up to a maximum of 2576px / 3.75MP (megapixels). You aren't tied to one fixed size, but captures beyond that ceiling fall outside the supported range, so reduce them to fit within it. You may not want to sit at the ceiling anyway: Anthropic's internal computer use testing found that 1080p images give a good balance of performance and cost.